**Q: We're sizing up the D&B Hoovers connector for our team's Claude setup. I assumed every tool in it is a search or lookup, with nothing for lists or email. True?**

That assumption doesn't match the tool list. D&B Hoovers is a Claude marketplace connector that gives Claude access to D&B commercial intelligence, and its 24 listed tools include `ListReadTool`, `ListWriteTool`, `EmailGenerationTool` and `ReportingTool`. Two of the four have `List` in the name, one with `Read` and one with `Write`. The other two are named for email generation and reporting. Search tools are present as well, for instance `CompanySearchTool`, `ContactSearchTool` and `IDSearchTool`, but they are only part of the set.